**Where does the strict flag go in a Messages API tool definition? Inside `input_schema`?**

Outside it. For strict tool use, which makes the input Claude writes match your schema, `"strict": true` sits at the top level of the tool, next to `name`, `description` and `input_schema`. The flag also requires one setting inside the schema: `"additionalProperties": false` on every object.

```json
{
  "name": "queue_stamp_request",
  "description": "Queues a drawing set for a professional engineer's stamp.",
  "strict": true,
  "input_schema": {
    "type": "object",
    "properties": {
      "drawing_set_id": {"type": "string"},
      "revision": {"type": "integer"}
    },
    "required": ["drawing_set_id", "revision"],
    "additionalProperties": false
  }
}
```

In this definition, the two lines that strict depends on are the flag after `description` and the last line of the schema.